**Where to find more deployment examples for the gateway on AWS**

Teams planning to run Claude apps gateway on AWS, and looking for examples that span different customer environments, can turn to a collection that AWS itself maintains. It lives in the `claude-apps-gateway` directory of the `aws-samples/anthropic-on-aws` GitHub repository, on the `main` branch. The full address of these AWS-maintained samples is https://github.com/aws-samples/anthropic-on-aws/tree/main/claude-apps-gateway.